**What's the newest version of the code execution tool?**

*I'm wiring Claude's sandboxed code runner into a new Claude API project. Which version string is the most recent?*

The latest is `code_execution_20260521`. Anthropic's code execution tool, which lets Claude run Bash commands and manipulate files in a sandboxed container, has three current versions, each building on the previous one. `code_execution_20250825` supports Bash commands and file operations. `code_execution_20260120` adds REPL state persistence and programmatic tool calling from within the sandbox. `code_execution_20260521` is the newest of the three.

Every supported model accepts all three. On Claude Haiku 4.5, programmatic tool calling and REPL state persistence aren't available, so the newer versions behave like `code_execution_20250825` there.